Dev is a solo planner with no technical staff. New software has usually meant waiting for a contractor, and he wants to know whether he can get an AI assistant linked to his tools on his own.

Anthropic says that setting up Claude for Financial Advisors, its plugin of skills for advisory practices, is easy and needs no help from IT. Dev first installs the plugin in Claude. He then starts with this prompt:

```
Onboard me to Claude for Financial Advisors
```

From there, Claude's guided setup walks him through connecting his tools. The choice of which ones to connect is his, so he can link his CRM (customer relationship management) system and his planning software and leave the others unconnected.